**Stopping an identity token from being exchanged twice**

Rafael, a security engineer at a media company, notices that a build job printed its identity token into a log. He asks whether the same token could be presented to Anthropic a second time.

The relevant control in the Claude API's workload identity federation is `check_jti` on the federation issuer, the record of a trusted identity provider. It decides whether the jwt-bearer exchange enforces JTI single-use, which is replay protection, for tokens from that issuer. It defaults to true, so an issuer created through `POST /v1/organizations/federation_issuers` without the parameter has it on.

There is one exception. The check applies only to assertions (the signed JWTs being exchanged) that carry a `jti` claim, the token's ID. Tokens without that claim are accepted with no single-use enforcement. Rafael decodes a sample token to confirm that his provider includes `jti`.